**Decision guide: which usage credit spend limit to set**

Usage credits cover work in Claude, Claude Cowork and Claude Code beyond a seat's included limit on Team and seat-based Enterprise plans. Owners and Primary Owners cap that spending with monthly limits at several scopes.

**To cap the total, use the organization-wide limit.** It is available on Team and seat-based Enterprise plans, and it controls all usage credit spend regardless of seat or individual limits. Go to Organization settings > Usage, find Usage and spend limits, click "Adjust limit", and finish with "Set spend limit" (after entering an amount) or "Set to unlimited". Edits take effect at once.

**To treat everyone on a seat type alike, use a seat-tier limit.** Only seat-based Enterprise plans have this. On the "By group" tab, click "..." beside the limit for Standard seats or Premium seats, then "Edit limit". Choose "Set dollar amount" or "Unlimited" and confirm with "Set limit".

**To cap a group, use a group spend limit.** Enterprise plans can set limits at the group level as well as organization-wide.

**To fit one person's role or needs, use an individual limit.** In Spend limits by user, click "..." by the member, select "Edit limit", enter the amount and click "Set limit". A member given "Set to unlimited" remains subject to any organization or seat-level limit.

**Weigh the cost of a low limit.** A member who reaches an individual limit has credits paused until the month ends and must wait for usage limits to reset. Exceeding a spend limit blocks Claude, Cowork and Claude Code until the next billing period or an adjustment of the limits.